The `ui-toolkit/web` skill, part of the partner-built Zoom plugin in the GitHub repository anthropics/knowledge-work-plugins, is a reference for the Zoom Video SDK UI Toolkit, a prebuilt video UI library for the web. Its minimal working example opens with two imports, one for the library and one for the stylesheet:

```javascript
import uitoolkit from "@zoom/videosdk-zoom-ui-toolkit";
import "@zoom/videosdk-ui-toolkit/dist/videosdk-zoom-ui-toolkit.css";
```

The first line binds the library to the name `uitoolkit`. The second line loads the CSS file and binds no name.